# Questions and answers: hooks in Claude Code

**What is a hook?**
A hook lets you run logic deterministically at a point in the Claude Code agent lifecycle. Each hook is attached to a named event. The quickest way to begin is to ask Claude to add one.

**Which event loads fresh context at launch?**
`SessionStart` does. It can dynamically load context each time you start Claude.

**How do `PreToolUse` and `PostToolUse` differ in practice?**
A common use of `PreToolUse` is logging every bash command that the model runs. A common use of `PostToolUse` is auto-formatting code after a Write or Edit so that CI does not fail.

**Can permission prompts be reviewed outside the terminal?**
Yes. A `PermissionRequest` hook can route them to Slack, WhatsApp or Opus. Routing them to Opus lets the model scan for attacks and auto-approve the requests that are safe.

**What restores instructions after the context is compressed?**
A `PostCompact` hook can re-inject critical instructions after context compression.

**What is the `Stop` event for?**
It has two common uses: running deterministic checks on long tasks, and nudging Claude to keep going.

**Is a `Stop` hook the only option for a very long task?**
No, it is one of three recommended approaches, and it is the preferred one when the workflow must be auditable. The second is to prompt Claude to verify with a background agent once it finishes. The third is the "ralph-wiggum" community plugin. Community plugins are not reviewed or sanctioned by Anthropic, so anyone in a managed environment should check with an administrator before installing one.